**I'm creating a Claude API key to take over from our old workspace key. Wouldn't organization-wide scope be the sensible default?**

Scope it to the same workspace as the legacy workspace key, unless your integration needs more than one workspace. That guidance applies whether the replacement is a personal key or a service account key.

Scope determines where a key works. A key scoped to one workspace works only there, and its requests can omit the `anthropic-workspace-id` header. A key scoped to the organization works in several workspaces, so every Claude API request must name one in that header. Leaving it out returns a 400 `invalid_request_error`. Choose organization scope when the integration really does span workspaces.